A single-agent system, as Anthropic's guide "Building effective AI agents" describes it, is one in which an AI-powered agent operates in a continuous loop: it perceives the environment, decides on next steps and acts to accomplish a goal. Typically a user gives the agent a task. The agent formulates a plan, executes actions with its available tools, observes the results and adjusts its approach based on feedback. It repeats the cycle until the task is completed or it reaches a stopping condition like "pause here for human review."